**`unreadable` versus `not_checked`: aren't both just "failed"?**

*I'm tempted to merge them into a single error bucket in my report.*

They point to different causes. In the `purview_sensitivity_labels` field of the Claude Compliance API, which reports Microsoft Purview sensitivity labels (beta for Claude Enterprise), `unreadable` means Anthropic couldn't read a label. A damaged, password-protected, or older-format Office file can produce it. `not_checked` means Anthropic didn't read the labels, as happens with files over 30 MiB, or that the read didn't finish.

A third `type` value, `not_applicable`, is about the kind of file. Anthropic doesn't read labels from some kinds, such as images. Keeping all three separate lets your report distinguish a locked workbook from an oversized deck or a screenshot.